**I'd love to click something in my Claude Code status bar and have it open a link. Can the script do that, and will it work in any terminal?**

The script can do it, but not every terminal will cooperate. A Claude Code status line script makes text clickable by printing OSC 8 escape sequences, which turn a piece of output into a hyperlink. This requires a terminal that supports hyperlinks, like iTerm2, Kitty, or WezTerm.

To follow the link, use Cmd+click on macOS or Ctrl+click on Windows and Linux. If what you want is a clickable badge in the footer when an ID appears in the conversation, the `footerLinksRegexes` setting does that without a script.